# Troubleshooting Update Session Resource requests

These entries cover two mix-ups with Update Session Resource, the Managed Agents beta endpoint that gives a session resource a new authorization token.

## The request was written for one platform and aimed at another

Compare your call with the form that belongs to your platform. On the Claude API, the host is `api.anthropic.com` and the bearer credential is your API key:

```bash
curl https://api.anthropic.com/v1/sessions/$SESSION_ID/resources/$RESOURCE_ID \
    -H 'Content-Type: application/json' \
    -H 'anthropic-version: 2026-10-21' \
    -H 'anthropic-beta: managed-agents-2026-04-01' \
    -H "Authorization: Bearer $ANTHROPIC_API_KEY" \
    -d '{"authorization_token": "ghp_exampletoken"}'
```

On Google Cloud (Anthropic managed), two things change. The URL gains a prefix that holds the project and the workspace ID and ends in `/invoke`, and the bearer credential comes from `gcloud`:

```bash
curl https://claude.googleapis.com/v1/projects/$ANTHROPIC_GOOGLE_CLOUD_PROJECT/locations/global/workspaces/$ANTHROPIC_GOOGLE_CLOUD_WORKSPACE_ID/invoke/v1/sessions/$SESSION_ID/resources/$RESOURCE_ID \
    -H 'Content-Type: application/json' \
    -H 'anthropic-version: 2026-10-21' \
    -H 'anthropic-beta: managed-agents-2026-04-01' \
    -H "Authorization: Bearer $(gcloud auth application-default print-access-token)" \
    -d '{"authorization_token": "ghp_exampletoken"}'
```

The version header, the beta header and the body are identical in both. When porting a script to Google Cloud, check that the project and workspace variables are set, that the location segment reads `locations/global`, and that the `Authorization` header uses the `gcloud` access token.

## The target is a memory store

A `BetaManagedAgentsMemoryStoreResource` object stands for a memory store attached to an agent session. The type shows up among the endpoint's return values, which can suggest that a memory store accepts a new token. Rotation is currently supported only for `github_repository` resources. Check that `RESOURCE_ID` refers to a GitHub repository resource before sending `authorization_token`.